**`path` marks the end of the region to compare**

`path`, in an `input_transformations` entry from the Claude API (beta header `thinking-binding-controls-2026-08-01`), is always the thinking block's place as you sent it, which the position in the 400 error doesn't guarantee.

```json
{
  "type": "thinking_dropped",
  "path": "messages.1.content.0",
  "reason": "prefix_binding_mismatch"
}
```

Take the first entry with this reason, and compare `system`, `tools`, and `messages` up to its `path` with the conversation as it stood when that block was produced. If every block is listed, begin with `system` and `tools`.